**Opus versions for Managed Agents async tools? And does the answer change by cloud?**

Four Opus models support async tools in Claude Managed Agents: Claude Opus 5.6, Claude Opus 5.5, Claude Opus 5, and Claude Opus 4.8. The answer is the same on each platform that offers the feature, so all four are listed on the Claude API, on Claude Models on Google Cloud (Anthropic managed), and on Claude Platform on AWS.

Async tools let an agent continue working and respond to your messages while its tool calls run. The status is Beta on all three platforms, and requests need the beta header `managed-agents-2026-04-01`. Claude Opus 4.8 is the lowest Opus version number on the list, and no other Opus 4 version appears on it.